**Test connection does not cover file frames**

**Test connection** in Claude Enterprise Inference hooks sends a synthetic test prompt and no file frame, the frame type used by the beta checks on uploaded files. Its result is limited accordingly. A verdict proves that the AI security server answered. It does not show that the server inspects file frames, and it does not show that the server accepts large request bodies.